**Writing a test for a cold cache: system message holds a big document, nothing is cached yet. What should I assert on `usage`?**

Assume the document is the last `system` text block in your Claude Messages API request and carries `"cache_control": {"type": "ephemeral"}`. The first request should report:

- `cache_creation_input_tokens`: the tokens in the entire system message, including the document
- `cache_read_input_tokens`: 0, since a first request has nothing to hit
- `input_tokens`: the tokens in the user message only

Don't assert that `input_tokens` includes the document, because those tokens are counted under cache creation. In the Python SDK, `print(response.usage.model_dump_json())` shows all three values. Rerunning the test within the cache lifetime produces a hit, with different numbers.